A school-bus routing vendor keeps a dependency register with a row for each outside service, and the column "earliest date this could go away" is blank for the model behind its dispatcher assistant.

For Claude Opus 5.6 (`claude-opus-5-6`), the availability details fill in the row. The model was released on December 21, 2026, with the status Active (latest). Its retirement is set for not sooner than December 21, 2027, one year after release.

The wording matters for the register. December 21, 2027 is the earliest possible retirement date, not an announced shutdown day. The vendor should enter it as a lower bound and can plan on Claude Opus 5.6 not being retired before then.